Five new disputes have reached the only litigator at a regional grocery chain this quarter. Each one is recorded differently, and she cannot say which deserves attention first. The Litigation Counsel Plugin (`litigation-legal`), in Anthropic's GitHub repository anthropics/claude-for-legal, supports in-house litigation counsel who manage a portfolio of matters like hers.

It works in three stages. A cold-start, the plugin's first-run interview, captures her risk calibration, dispute landscape and house style, and these become the frame every matter is triaged against. Uniform intake then turns each new matter into a structured log entry and a per-matter history file, so all five disputes take the same shape. Status rollups and deep-dive briefings read from that log. Every output is a draft for attorney review, so she still reviews, verifies and decides.